**Counting API requests for one meta-summarized contract (Python, Claude Opus 5.6)**

*100,000-character contract, chunk-and-merge. How many calls?*

Six: one per chunk plus one final call. With 20,000-character chunks, your contract yields five. In this shortened Python version of the pattern, `summarize_document()` is a helper that sends one Messages API request and returns the summary text, and `client` is `anthropic.Anthropic()`:

```python
def chunk_text(text, chunk_size=20000):
    return [text[i : i + chunk_size] for i in range(0, len(text), chunk_size)]


def summarize_long_document(
    text, details_to_extract, model="claude-opus-5-6", max_tokens=16000
):
    details_to_extract_str = "\n".join(details_to_extract)

    chunk_summaries = [
        summarize_document(
            chunk, details_to_extract, model=model, max_tokens=max_tokens
        )
        for chunk in chunk_text(text)
    ]

    final_summary_prompt = f"""Combine the following summaries of the document from different truthful sources into a coherent overall summary:

    <chunked_summaries>
    {"".join(chunk_summaries)}
    </chunked_summaries>

    Focus on these key aspects:
    {details_to_extract_str}
    """

    response = client.messages.create(
        model=model,
        max_tokens=max_tokens,
        system="You are a legal expert that summarizes notes on one document.",
        messages=[
            {"role": "user", "content": final_summary_prompt},
        ],
    )

    return next(block.text for block in response.content if block.type == "text")


long_summary = summarize_long_document(document_text, details_to_extract)
```

The list comprehension makes the five chunk requests, and `client.messages.create` makes the sixth.